**Keeping undecided details out of a role spec**

At intake time a hiring manager may not have settled the comp band or how flexible the location is. Those points belong on a short list for the live sync, apart from the role spec itself. Claude Cowork makes that separation when the intake prompt, after asking for the spec in the standard format, also asks it to list "what's still open for the recruiter."